**I need to tell my team what changes once we move from the earlier Claude in Slack to Claude Tag. What will they actually notice?**

In channels, they will see that work belongs to the channel and not to the person who asked. The earlier app linked each user's claude.ai account and answered as that person. Claude Tag has one identity for the team, provisioned by an admin, and keeps one persistent session per thread that is shared with the channel.

Tell them also what stays put. They keep mentioning the same `@Claude` handle, and one-to-one direct messages still run on each user's own claude.ai account, because the move to a shared identity applies to channels.